Limiting a skill lookup to Anthropic-created skills takes the filter value `"anthropic"`, and limiting it to user-created skills takes `"custom"`. In the beta Anthropic Terraform provider (`anthropics/anthropic`), either String goes in `source`, the one attribute nested under `find_one_by` on the `anthropic_skill` data source. Setting `source` is optional, and the restriction to one origin applies only if it is provided.

```hcl
data "anthropic_skill" "from_anthropic" {
  find_one_by = {
    source = "anthropic"
  }
}
```